`/ship didn't commit your uncommitted work`, printed by Claude Code's `/ship` command when your pull request is already open, affects what Claude reviews. The outcome turns on the watch, which is Claude's ongoing work on the pull request from your session. If no watch can start, the review covers your uncommitted work. Otherwise, a review doesn't cover it, and your unpushed commits can go up with Claude's next push.